**The zero-setup way to make Claude Code test its changes**

When you want Claude to run tests on today's task and don't want to configure anything first, Claude Code has an option that fits every kind of task. The trade-off is that the judgment of whether the result is good enough stays with Claude rather than with the harness, which makes it the loosest form of checking. The option is a plain line in your prompt, such as `run the auth tests after, and keep going until they pass`.